**Fixing an MCP server's tool list in place**

A Claude beta Messages API request can skip asking an MCP server for its tools before sampling and work from a fixed list. The list comes from an earlier response, whose `mcp_tool_listing` block records what the server returned. Those entries, and no others, become the toolset's tools, still subject to the server-wide `default_config` and the per-tool `configs` overrides. The place to put the copied entries is the optional `tools` field of the `mcp_toolset` definition.

```json
{
  "type": "mcp_toolset",
  "mcp_server_name": "calendar",
  "default_config": {"enabled": true},
  "tools": [{"name": "list_events", "input_schema": {"type": "object"}}]
}
```